**Claude Tag's permission checker keeps stopping an action we're fine with. Is there a way to approve it ahead of time?**

That's what auto mode allow rules are for. An allow rule pre-approves an action in a scope's sessions that Claude's permission checker would otherwise flag or stop. Because the rules are set per scope (a channel, a workspace, or the whole organization), you can approve the action for the channel that needs it without approving it everywhere. They're configured in the Claude Tag admin settings at `claude.ai/admin-settings/claude-tag`, on the scope's page under **Claude's access**. Most controls there need the Owner role or, on the Enterprise plan, the **Claude Tag Admin** permission.